A type design student has redrawn several letters of Lora and wants to publish her variant under the same familiar title. Condition 3 of the SIL Open Font License 1.1 stands in the way. Anthropic's anthropics/skills repository lists Lora in THIRD_PARTY_NOTICES.md with Reserved Font Name "Lora", and the license defines a Reserved Font Name as any name specified as such after the copyright statement. No Modified Version may use that name unless the corresponding Copyright Holder grants explicit written permission. She can either obtain that permission or choose a different name. The restriction applies only to the primary font name as presented to users. Other reserved names in the same file include "Plex" for IBM Plex Mono, "Italiana", "Erica One" and "Libre Baskerville".